"Beta Service" is the label that applies to signing in with Claude. The term means prerelease software, and Anthropic offers it under two sets of terms: the customer's agreement with Anthropic (the Commercial Terms of Service is one example) and the Service Specific Terms. While the beta lasts, endpoints can change, parameters can change, and behavior can change. The feature might not be suitable for production use.